**30 minutes, 10 minutes and the end of `persistent`**

Thirty minutes is the longest deadline a watch can have in Claude Code from version 2.1.271, and single-prompt runs started with `-p` use 10 minutes. A no-timeout watch through the `persistent` option was replaced by this design, in which Claude is notified to re-arm the watch. These limits belong to the Monitor tool, whose watches now always carry a deadline.